**What comes back after changing a Workspace in the Claude API**

After renaming a Workspace or editing its tags through the Claude API, a developer can recognize success by the HTTP 200 status and the Workspace object in the response body. In Anthropic's sample of that object, the fields are `id`, `archived_at`, `compartment_id`, `created_at`, `data_residency`, `display_color`, `external_key_id`, `name`, `tags`, `type` and `user_profile_id`. The operation that produces this reply is Update Workspace, which is a POST to `/v1/organizations/workspaces/{workspace_id}`, where `workspace_id` is a string path parameter naming the Workspace to change.